Before announcing new safety rules to two hundred employees, a systems administrator wants proof that a device actually picks them up, without trying anything destructive. Her company runs Claude Desktop on 3P and sets the rules with `autoModeRules`, the key that tunes the classifier that reviews Claude's actions in Auto mode.

A harmless shell command makes a good test. On one device, she adds a `hard_deny` block rule for it:

```json
{
  "autoModeRules": {
    "hard_deny": [
      "$defaults",
      "Never run the logger command"
    ]
  }
}
```

The `"$defaults"` entry keeps the built-in rules. She then quits and reopens Claude Desktop, starts a session in Auto mode, and asks Claude to run the logger command. The last step is to check that the classifier blocks it, which confirms that the rules apply on that device.